A factory's reporting system talks to Claude Platform through a hand-written HTTP layer with no SDK. It starts Claude Managed Agents sessions, which are individual agent runs with their own containers, to compile shift summaries. The maintainer stripped beta headers from all Files API requests when that API left beta. Now he is adding a request that lists only one session's files.

That request needs a header again. Listing files filtered by a session's `scope_id` requires the Managed Agents beta header, and on raw HTTP it is sent as:

```
anthropic-beta: managed-agents-2026-04-01
```

The value is the Managed Agents one, not the old `files-api-2025-04-14`, which only brings back the old beta response shapes. His other Files API requests can stay as they are, because the Files API otherwise needs no beta header.